A healthcare banker has approved the summary page of a company profile and wants three more slides behind it. She asks whether they must repeat the four-block grid. They need not: the fsi-strip-profile skill, in the investment-banking plugin of Anthropic's anthropics/financial-services repository, allows free-form layouts on pages after the first.

The options that it names are two columns split 40/60 or 50/50, full-slide charts and sidebar layouts. The freedom has limits. Each later page elaborates on content from the first page, and typography and color scheme stay consistent throughout. For ordering, the skill suggests Products/Market first, then Financial Analysis, then Leadership, which would fill her three slides. Claude creates one slide at a time and waits for her explicit approval before starting the next.